The Delegation-Diligence loop joins two competencies from the 4D Framework, whose full set is Delegation, Description, Discernment, and Diligence. Claude Academy's course "AI Fluency for small businesses" applies this loop to working with customer data. Learners also practice data hygiene and privacy safeguards for times when they share sensitive business information with AI tools.